A utility company's billing team loads Anthropic access events into a warehouse that parses dates into native timestamps. When a developer formats them back into text and hashes the events, the results no longer match.

The Access Transparency transparency log (beta, for eligible customers, on the Claude Compliance API) hashes each event as a leaf whose strings are taken byte for byte as the Activity Feed serves them. That covers both timestamps and `reason_code`. Keeping the original strings avoids the problem. A re-derived timestamp must reproduce the served rendering exactly:

- Both use RFC 3339 UTC with a `Z` suffix.
- `created_at` has no fractional digits when its microseconds are zero, as in `2025-07-08T18:40:00Z`, and exactly six otherwise.
- `accessed_at` has zero, three, six, or nine fractional digits, the shortest that preserves its nanoseconds exactly.

The two fields need separate formatting logic because their fraction rules differ.